**Apart from flights and friends, what other tools come with Tineo's Claude plugin?**

Beyond its flight and friend-request tools, the plugin that connects the Tineo travel-planning service to Claude includes these tools, meaning named operations available to Claude:

- `assistant_airbnb_search_trip`
- `assistant_airbnb_search_user`
- `audit_travel_documents`
- `batch_segment_create`
- `diagnose_failed_import`
- `generate_packing_list`
- `get_day_of_travel_brief`
- `get_travel_stats`
- `affiliate_program_catalog`
- `discover`
- `fetch`

Two of the eleven names refer to Airbnb search, one ending in `_trip` and the other in `_user`. A Tineo account is required, and changes made through the plugin update the Tineo itinerary without booking, canceling or changing reservations with travel providers or charging your card.